Subscribers to a genealogy service hand a family name to an agent running on Claude Managed Agents, which is in beta on the Claude API and Claude Platform on AWS. Now and then a customer gets an empty family report marked "complete," because the developer's code counts every turn with `stop_reason.type` `"end_turn"` as a success.

Some of those turns may have been refused. A refused turn finishes with a `session.status_idle` event in the session's stream, and two fields on that event need checking. Count the turn as refused when `stop_reason.type` is `"refusal"` or when `stop_details.type` is `"refusal"`.

Checking one field misses cases. A refused turn can still report `stop_reason.type` as `"end_turn"`. Meanwhile `stop_details` is `null` on every other kind of turn, and it can also be `null` on a refused one, so a `null` value doesn't prove the turn went through.